Picking an Opus model for a token-budgeted agent takes care when Microsoft Foundry is hosted on Azure. Neither Claude Opus 5.6 nor Claude Opus 4.7 is listed; the Opus choices are Claude Opus 4.8, Claude Opus 5 and Claude Opus 5.5. Outside that family, Claude Sonnet 5.5, Claude Sonnet 5.6 and Claude Haiku 5.5 complete the set, while no Fable or Mythos model is included. These six are the models for which Microsoft Foundry (hosted on Azure) offers task budgets, an advisory token allowance in beta on the Messages API.